**Covering our engineers' own Claude usage with EFS**

*Apart from what we offer customers, our engineers use Claude in an internal organization on Claude Models on Google Cloud (Anthropic managed). I was about to open the Verification Portal to get EFS for that one. Right place?*

No, the portal isn't the route for that. To use Enterprise Frontier Safeguards (EFS) for your own team's work in an internal organization, contact your Anthropic account team instead of going through the Verification Portal. This holds on Claude Models on Google Cloud (Anthropic managed) and on Claude Platform on AWS. On those two platforms, the portal is where an admin accepts the terms when your company is setting up to offer EFS to its customers, which is a separate task from internal use.